A procurement manager has mapped his team's purchase approval routine and assumes the new agent will simply copy it step for step.

Anthropic's forward deployed engineering (FDE) team suggests a different starting move in "How Anthropic's engineers turn ideas into AI agents" (December 7, 2026). Before designing the agent, reimagine the process: ask what the end-to-end workflow should look like with an agent in it. Some steps will go away, some will be added, and the flow itself may change. It also helps to plan early how the new process fits with related workflows that depend on it.

The resulting target state sets out which steps the agent takes, which stay with people, what those people will do differently, where a person reviews the agent's work, and what happens to a case the agent cannot handle.